**Welcome letter: your first week on the Claude encryption key project**

Hi Tomás,

You are joining the work to put our own AWS KMS key to use in Claude. The feature is called customer-managed encryption keys, or CMEK. We create a key in AWS KMS, grant Anthropic access to it, and then use it in Claude Platform or Claude Enterprise. Our project targets Claude Platform.

Start by signing in to the Claude Console and reading the sidebar. If it says **Account managed by AWS**, tell me right away, because the standard AWS KMS procedure would be the wrong one for us and we would switch to the setup for CMEK on Claude Platform on AWS.

Next, confirm three things about the organization: CMEK has been turned on for it, the Compliance API is on, and Anthropic has approved it for Access Transparency. The person doing the Claude side must be an Organization Admin on Claude Platform. Had we been setting this up on Claude Enterprise, the role would have been Owner or Primary Owner.

You will also need to pick a workspace. It has to be one that retains data. I suggest creating a fresh one, since anything already stored in an older workspace stays under Anthropic's key.

If you would like Claude Code to handle the setup, enter this in a session:

```text
/claude-api help me configure a customer-managed encryption key with AWS KMS
```

Send me your findings on the sidebar, the role and the workspace by Friday.

Marit